Two kinds of cost appear on the AWS account of a customer that runs Claude agents through Amazon Bedrock. One is Claude model usage, the agents' usage included, at existing Amazon Bedrock pricing. The other is whatever AWS resources the agents consume, at their existing prices. Anthropic states that nothing extra is charged for Claude Managed Agents itself under Claude Managed Agents for Amazon Bedrock, announced in public preview.